**Questions admins ask about Claude Enterprise adoption numbers**

**Our usage count is high. Does that prove the rollout worked?**
It does not. Adoption numbers in Claude Enterprise analytics are diagnostics rather than proofs, and one enthusiastic team can produce a high count.

**Does a low number identify the problem?**
A low number identifies where to look, and it leaves open what you will find there. A given dashboard shape can usually be traced to more than one cause. A team that was never properly enabled is one possible explanation for a low count.

**Members try Claude once and then stop. Which signal shows this?**
Members returning week over week shows it. This is a breadth signal, the kind that tracks how many members use Claude and whether usage is taking hold. When the return number is low, review onboarding and expectations, and ask what the first session promised.

**How can we tell whether work is being reused?**
Watch skills and/or projects in use. As a depth signal, the kind that tracks how much members rely on Claude, it indicates whether work is compounding into workflows that other members reuse. A low reading directs attention to your governance posture and whether it is letting transformative work spread.

**Should we require each team to create a set number of skills or projects?**
No. None of the adoption numbers is a target to manage, whether it counts skills, projects, returning members or anything else on the dashboard. From the month a diagnostic is turned into a quota, members optimize for the number instead of the work.